Sessions for a food truck's menu-planning agent start fine, yet every request to save its long-term notes fails with status `400`. The developer's request log shows two beta values on the failing calls: `managed-agents-2026-04-01` and `agent-memory-2026-07-22`.

That pair is the cause. The notes are kept in a memory store, the beta Claude Managed Agents feature for cross-session memory, and a memory store request carrying both headers returns a `400` error on the Claude API, Claude Platform on AWS and Claude Models on Google Cloud (Anthropic managed). In code that sets beta headers explicitly, the fix is a replacement, not an addition: on memory store calls, send `agent-memory-2026-07-22` in place of `managed-agents-2026-04-01`. Session calls, including attaching a store to a session, keep `managed-agents-2026-04-01`. Amazon Bedrock differs, because memory store requests there use `managed-agents-2026-04-01` only.